**Odd one. We uploaded a custom Skill months ago, it's definitely not deleted, yet since moving off the Skills beta our admin page can't load it. Is it corrupted?**

Probably not corrupted, more likely empty. The `skills-2025-10-02` beta of the Claude Skills API let you delete a Skill's only remaining version, which left a Skill with no versions at all. Such a Skill has no current version to return, so `GET /v1/skills/{skill_id}` answers with a 400 error and list responses leave it out.

You have two ways forward. Upload a version to the Skill, and it can be retrieved and listed again. Or, if nobody needs it, delete it: deletion still works on a Skill in this state. Without the beta header, deleting a Skill's only version returns a 400 error, so a replacement has to be uploaded first.